An operations engineer named Hye-jin plans to let an agent renew her agency's web addresses overnight with nobody watching. One scenario worries her: the network drops in the middle of a purchase, the agent tries again, and the account is billed twice for the same renewal.

The Porkbun MCP server, Porkbun's official plugin that exposes its v3 API as tools for AI agents, addresses this case. According to its Claude marketplace listing, the server is "Built for autonomous use", and its write tools attach an Idempotency-Key so that retries never double-charge. An idempotency key is an identifier sent with a request so that a repeat can be recognized as the same request.

The write tools attach the key themselves. By the listing's account, if Hye-jin's agent repeats a renewal after a dropped connection, the retry does not produce a second charge.